Nothing in the launch script for a podcast network's episode-archive assistant says where the Claude API lives. The author assumed the tunnel bootstrap tool would have that address built in, and a teammate reviewing the script asks whether it does.

It does not. In MCP tunnels on Claude Platform, a research preview, the `setup init` command attaches to or creates a tunnel and registers its CA certificate. It needs the Claude API base URL, which is a required setting with no default. There are two ways to supply it: the `--api-url` flag, or the `API_URL` environment variable, which `setup init` also reads.

```bash
docker compose run --rm setup init \
  --api-url <claude-api-base-url> \
  --output dir:/path
```

If `API_URL` is present in the environment where the `setup` binary runs, the flag can be left off. One of the two has to carry the value.